**Seven stable platforms for refusals and fallback troubleshooting**

Claude's refusals and fallback troubleshooting guidance gives fixes for empty responses, repeated refusals, and refusals that no fallback retried. It lists seven platforms, each with the status stable:

- Claude API
- Amazon Bedrock
- Amazon Bedrock (bedrock-runtime)
- Claude Platform on AWS
- Claude Models on Google Cloud (Anthropic managed)
- Claude Models on Google Cloud (Google managed)
- Microsoft Foundry